A developer-experience researcher named Tomás suspects that engineers often type follow-up instructions while Claude Code is still busy running tools. He wants to separate those interjections from the prompts that begin new work.

The `claude_code.user_prompt` event in Claude Code's OpenTelemetry logs export records this in its `delivery.mode` attribute. The value is `"mid_turn"` when Claude Code took the prompt from the queue during a turn that was already running, as with a message queued while Claude runs tool calls. When the prompt started a turn, the attribute is not set at all, so Tomás finds those prompts by filtering for its absence.

`delivery.mode` requires Claude Code v2.1.324 or later, so he limits the study to machines on those versions. Events are exported when `CLAUDE_CODE_ENABLE_TELEMETRY=1` is set and `OTEL_LOGS_EXPORTER` is configured.